**Q: I saw `ListAgents` and `SendMessage` mentioned for Claude Code. What's the syntax for running them?**

You don't run them. Both are tools that Claude uses for cross-session messaging, the Claude Code feature for passing text between your sessions. Claude calls `ListAgents` to discover the target session and `SendMessage` to send the message, and you never invoke either one yourself. A message gets sent in one of two ways. Claude may decide on its own that another session needs to know something, for example after making a change that affects that session's work. Or you ask in plain language, telling Claude what the other session should know or do, and Claude handles the tool calls.